# Reference card: adaptive thinking field names by SDK language

Moving a Claude API request to adaptive thinking (where Claude decides how much to think) from extended thinking (where you set a manual budget) touches four fields. Their spelling depends on the Anthropic SDK language.

| API field | Java, PHP | C#, Go |
| --- | --- | --- |
| `thinking` | `thinking` | `Thinking` |
| `budget_tokens` | `budgetTokens` | `BudgetTokens` |
| `output_config.effort` | `outputConfig.effort` | `OutputConfig.Effort` |
| `max_tokens` | `maxTokens` | `MaxTokens` |

**`thinking`: change it.** Give it the value `{type: "adaptive"}`. If the model has thinking always on or on by default, leaving the field out is also valid.

**`budget_tokens`: delete it.** An adaptive request carries no budget. Search a Go or C# codebase for `BudgetTokens`, and a Java or PHP codebase for `budgetTokens`, before pointing it at Claude 4.7 or any later model, because the API answers that field with a 400 error on those models.

**`output_config.effort`: add it.** This field now governs how deeply Claude thinks. Do not compute the level from the deleted budget. Take the recommended effort levels as the starting point, then test several levels against your own evaluations.

**`max_tokens`: recheck it.** The limit covers thinking and response text together, so it must have room for both. When a response ends with `stop_reason: "max_tokens"`, either raise the limit or choose a lower effort level.